**Lag, conflict and unresolved pair compared**

The alts-brief skill in Claude for Financial Advisors, Anthropic's plugin for advisors, distinguishes three ways in which two sources of alternative-investment data can fail to line up. Each gets its own treatment.

| | Lag | Genuine conflict | Unresolved pair |
|---|---|---|---|
| Trigger | Same fund, different as-of dates | Same fund and date, figures disagree; or undated facts disagree | Names match but for fund number, share class or a one-sided legal suffix; or an identifier no source ties to a name |
| Effect on totals | Fund counted once at the latest-dated figure | Neither figure is picked | Two rows, both counted, with the pair named |
| Advisor asked? | No | Yes, as a blocking question before finalizing | Yes, under "For the advisor" |

Lag is expected because each platform marks alts net asset values (NAVs) on its own schedule, often a quarter apart. The older figure appears with its platform and date but drives no total or flag, the stale as-of flag included. Lag never accounts for figures orders of magnitude apart, whatever their dates; the Magnitude-Conflict Convention covers those.

A conflict arises when sources at one date miss the required agreement, which is exact for commitment and called-to-date and to rounding for NAV. Undated facts such as a lockup end or a call's due date must also agree. The question cannot be placed among the "For the advisor" items, and a brief written before the answer is marked a draft with the conflict open.

An unresolved pair might be Fund V beside Fund VI, or Class A beside Class I or no class. Affected totals and flags state what they would be if the pair is one fund, because counting one fund twice unannounced overstates the book. Where the two differ at one as-of date, the advisor is also asked which figure is right if they are one fund.